Models that a Claude apps gateway policy blocks through `deniedModels` or `availableModelsMatch: exact` are kept out of Claude Desktop's model list, provided the gateway server runs Claude Code v2.1.299 or later. To control which models Claude Desktop receives in the first place, edit the matched policy's Claude Code settings (its `cli` or `code` block in `gateway.yaml`): the gateway builds the list from the `availableModels` key there.